During code review at a greenhouse sensor company, a pull request adds a validator that drops any security sign-off event with an unknown action or an extra key. It also turns `oauth_conditional_access` into a category by cutting at the first underscore.

Both choices should be reversed for Security posture activities in the Activity Feed of Claude's Compliance API. The documented values of `control`, `action` and other fields may not be all that arrive. A consumer passes unlisted values through and ignores fields that it does not expect. The `control` field identifies the security control that the attestation (the recorded sign-off) applies to, and it is an opaque string: store it and compare it whole.

```python
KNOWN = {"attested", "changed", "renewed", "cleared", "lapsed"}

def forward(activity):
    action = activity.get("action")
    return {
        "control": activity.get("control"),
        "action": action,
        "action_listed": action in KNOWN,
    }
```

In this Python version, an unfamiliar action is flagged and still forwarded.